**Design note: who can approve tool use through a Claude Code channel**

A Claude Code channel is a local MCP server that pushes external events into a session. The feature is in research preview, and Team and Enterprise organizations have to turn it on explicitly. This note concerns permission relay, in which a two-way channel shows tool approval prompts in a chat app and carries the answer back.

**What relay adds.** Three changes turn a chat bridge into a relay: the entry `claude/channel/permission: {}` under `experimental` capabilities in the `Server` constructor, a handler that sends each `notifications/claude/channel/permission_request` out through the platform API, and an inbound check that converts `yes <id>` or `no <id>` into a `notifications/claude/channel/permission` verdict.

**Whether to add it.** After those changes, the ability to reply through the channel is the ability to allow or refuse tool calls in the session. A channel that authenticates its senders may declare the capability. A channel that doesn't should leave it out.

**Where authentication sits.** The inbound handler works in a fixed sequence. In TypeScript, with `allowed` as the set of permitted sender IDs, its first line is:

```ts
if (!allowed.has(message.from.id)) return
```

Only a message that survives this gate is tested for the verdict format. A match produces the permission notification, and anything else is forwarded as chat with `notifications/claude/channel`.

**What Claude Code guards itself.** Each prompt carries a request ID of five random letters. On the rare occasion that an ID duplicates one from an earlier prompt in the same session, Claude Code stops accepting channel verdicts for it, because an answer meant for one prompt could otherwise approve the other. That prompt has to be answered at the terminal.